**Q: What commands get the Claude Agent SDK Excel Demo running?**

With Node.js 18+ or Bun installed, clone Anthropic's demos repository, move into the demo's folder and install its dependencies:

```bash
git clone https://github.com/anthropics/sdk-demos.git
cd sdk-demos/excel-demo
npm install
# or bun install
```

Next, configure your Anthropic API key. You can set the `ANTHROPIC_API_KEY` environment variable, or let the application prompt you for the key on first run. Then launch the Electron desktop app:

```bash
npm start
# or bun start
```

Both the install step and the start step have a Bun equivalent, shown in the comments. The Excel Demo is for local development only and should not be deployed to production or used at scale.